idealista has a listing in the Claude marketplace, at claude.com/marketplace/plugins/idealista, under the tagline "Find properties to buy or rent." The listing connects the idealista property service with Claude, so that a person can look for property in the course of a conversation with Claude. Both purchases and rentals are covered, and the page carries an "Add to Claude" link for making the connection.